Job changes and website visits are examples of simple intent signals in sales. An alternative is to look for true strategic alignment between a company and a product, which calls for extracting and synthesizing insights and not just generating content. Anthropic's customer case study attributes this approach to Tome, the maker of an AI sales assistant that runs on Claude.